Access to 30+ years of financial data is on offer to AI assistants through a Claude marketplace plugin, on one condition: the user must have an API key from Financial Modeling Prep. The address given for getting that key is jeroenbouma.com/fmp. The plugin with this requirement is Finance Toolkit, whose listing describes 200+ financial metrics calculated from raw financial statements.